# Six mistaken beliefs about running the Claude SDK browser toolset

The browser toolset is a beta class in the Claude Python and TypeScript SDKs. It passes Claude's browser calls to a driver, the code that operates the browser.

**"The toolset runs inside the browser's container."** It runs in the process of the code that calls the API, whether you use the tool runner or `tool_result` (TypeScript: `toolResult`). That code holds your API key and the conversation, so it belongs outside the browser's container, and the browser is then treated as remote.

**"Only hosted browsers are remote."** Any browser that shares no filesystem with the SDK's process is remote, including one in another container or at a DevTools URL. The URL policy, request interception, and `confirm` keep running in your process in each case.

**"A container is isolation enough."** It should also be dedicated to one session and minimally privileged (a VM is the alternative): non-root, read-only root filesystem where the browser allows it, fresh profile, no credentials in the environment, no host mounts except configured upload and download directories, and no filesystem shared with Claude's other tools.

**"Only page text can be hostile."** Screenshots, console entries, network entries, tab titles, and download names are untrusted too.

**"A file policy concerns upload paths alone."** A `BetaFilePolicy` also vets each upload's document IDs and determines whether a download's path is shown to Claude.

**"A hosted session's connection URL is safe to log."** It can contain a key. Keep it and the provider's API key out of logs, tool results, and error text. Any session recording duplicates what Claude saw and typed, under the provider's retention terms.